Priya runs a two-person sales team at a small software company. She spends her mornings looking up companies, reading about the people she is due to meet, and writing first messages to them. She wants to know whether an add-on for Claude covers all three jobs.

The Common Room plugin, listed in the Claude marketplace on claude.com, is aimed at that work. According to its listing, it turns Common Room into a "GTM copilot," where GTM stands for go-to-market. The listing names three core uses: researching accounts and contacts, prepping for calls with attendee profiles and talking points, and drafting personalized outreach across email, LinkedIn, and phone.

To get it, Priya opens the plugin's page at https://claude.com/marketplace/plugins/common-room and selects "Add to Claude," a link that opens in a new tab.